**Q: We're on a Team plan, and our internal tool uses the TypeScript Agent SDK to show usage credits. `monthly_limit` comes back `null`, so I'm printing "Unlimited". That's correct, isn't it?**

A: It isn't. In `SDKUsageReport`, the structured form of the `/usage` report, `rate_limits.extra_usage.monthly_limit` is `null` when this account has no spending cap of its own. On Team and Enterprise plans, don't render that `null` as unlimited. A label such as "No cap set on this account" matches what the field actually says. When `monthly_limit` is a number, it is in minor units of `currency`, which is cents for USD. The `SDKUsageReport` type is experimental and exported by Agent SDK v0.3.273 and later.